The `disabled` value of the Claude API's `thinking` parameter asks a model to answer without thinking, and support for it varies by model:

- Opus 4.8 and Opus 4.7 accept it.
- Claude Opus 5 and Claude Haiku 5.5 accept it at `effort` `high` or below and return 400 at `xhigh` or `max`.
- Claude Sonnet 5.5 rejects it and takes `{type: "between_tools"}` in its place.
- Claude Opus 5.5, Claude Opus 5.6, Claude Sonnet 5.6, Fable 5/5.1/5.2 and Mythos 5/5.1/5.2 return 400 at every effort level.

```json
{"thinking": {"type": "disabled"}}
```